**Does a scan finding block a Claude Enterprise plugin?**

A plugin scan finding that blocks use is reported as `fail` by the Claude Enterprise Plugins API, while a non-blocking finding is `warn`. A failed scan that was allowed in claude.ai also reads `warn`. A clean result is `pass`, and a scan with no verdict is `unknown`. These values fill `content_scan.assessment` only for a `completed` status; any other status leaves it `null`. The main concern behind a `warn` or `fail`, or the explanation for a missing verdict on an `errored` scan, goes in a companion field that is `null` if no concern was reported and in other cases: `content_scan.reason`.